`claude_code_metrics` reports Claude Code activity in each row of the Claude API's List User Activity response (`GET /v1/organizations/analytics/users`, Claude Enterprise plan, `read:analytics` scope). It has two parts. `core_metrics` holds `artifacts_created_count`, `commit_count`, `distinct_session_count`, `pull_request_count` and `lines_of_code`, which nests `added_count` and `removed_count`. `tool_actions` has one entry each for `edit_tool`, `multi_edit_tool`, `notebook_edit_tool` and `write_tool`, and every entry has this shape:

```json
"edit_tool": {
  "accepted_count": 0,
  "rejected_count": 0
}
```